`/phone/sites` is the Zoom Phone API path for phone sites. The Zoom Phone reference file `skills/rest-api/references/phone.md`, part of the partner-built Zoom plugin in the anthropics/knowledge-work-plugins repository, lists five site-level operations. Two act on the collection, listing sites and creating a site. Three act on a single site identified by `{siteId}`, getting its details, updating its details and deleting it.

```
GET    /phone/sites            listPhoneSites
POST   /phone/sites            createPhoneSite
GET    /phone/sites/{siteId}   getASite
PATCH  /phone/sites/{siteId}   updateSiteDetails
DELETE /phone/sites/{siteId}   deletePhoneSite
```